To keep requests small, Olu trims what his Rust research assistant sends back to Claude. He strips out everything but the visible text of earlier replies, includes the tool list only on the first request, and lets tool rounds run without limit.

The Rust version of the Model Context Protocol (MCP) "Build an MCP client" tutorial recommends the opposite on all three points. Assistant blocks, the pieces of content in Claude's reply, should be fed back exactly as they arrived, with thinking blocks and their signatures included. The tool list should be passed on every request, so that Claude can keep calling tools across turns. The number of tool turns per query should be capped; the tutorial's client does this with a constant named `MAX_TOOL_TURNS` and reports `[Stopped after 10 tool-use turns]` on reaching it.